**`host.name` is in OTEL_RESOURCE_ATTRIBUTES on my remote machine, along with a few other attributes, yet it's missing from Claude Code events and datapoints. What should I look at?**

Look for a space inside one of the values. When any value in `OTEL_RESOURCE_ATTRIBUTES` contains a space, Claude Code can leave `host.name` off events and metric datapoints. To find the offending value, start a terminal session of Claude Code on the remote machine and run `/status`, which shows which value has the space.

Then take the space out. If the value really needs one, percent-encode it as `%20`, as in `org.name=Example%20Organization`.